**Q: SSH option missing in Code, Claude Desktop on 3P. How do I enable it, and does anything sensitive get sent to the server?**

SSH sessions are turned on by the managed key `sshHostAllowlist` ("SSH host allowlist", a string array, since version 1.40609.0). When it's unset, SSH sessions are off unless the device's Claude Code managed settings list hosts. List the hosts you want, or use `*` to allow any host:

```json
{
  "sshHostAllowlist": ["dev1.corp.example.com"]
}
```

As for what travels: the app may forward the session's inference credential to the SSH host, though not an AWS sign-in or a Google credentials file. If `otlpEndpoint` is set, your collector endpoint and headers are added as well.